A cloud architect named Tomás runs model connections for a firm whose organization is managed in Anthropic's Enterprise Admin Console. One team wants its Amazon Bedrock connection pointed at an address of the firm's choosing. Another team uses Bedrock in AWS GovCloud and has never set an address.

Claude Code 2.1.336 (December 3, 2026) affected both teams. It added support for a base URL, the address a connection uses, on Amazon Bedrock, Mantle, Google Cloud's Agent Platform and Microsoft Foundry connections in organizations managed in the Enterprise Admin Console. The first team's Bedrock connection can therefore carry one.

For the second team, the same release changed Amazon Bedrock connections in AWS GovCloud with no base URL to use the FIPS endpoints. That change was limited to Enterprise Admin Console organizations and to GovCloud Bedrock connections where no base URL is set.